Commuters use a study-guide app whose backend streams Claude's answers. During testing, the team cuts the network after the first words have arrived, and the handler written for "could not connect" stays silent.

A connection lost in mid-stream needs its own handler in the Claude SDKs, and the class depends on the language:

- **Python:** `httpx2.TransportError`, for a connection that drops or stalls. `httpx2` is the SDK's HTTP library.
- **C#:** .NET's own `IOException` in `System.IO`.
- **TypeScript:** `AnthropicError` when streaming through `client.messages.stream()`. With `stream: true`, the error is the runtime's own, such as `TypeError`.

```python
import httpx2

try:
    stream_answer(question)  # the app's own streaming call
except httpx2.TransportError:
    mark_answer_incomplete()
```

The connection classes, `APIConnectionError` in Python and TypeScript and `AnthropicIOException` in C#, apply to failures before a response arrives. TypeScript code should match its handler to the streaming style that it uses.